The strings `"queued"`, `"starting"`, `"active"`, `"stopping"` and `"stopped"` are the five possible descriptions of a work item's current condition in a heartbeat reply from the Claude API. One of them comes back in the `BetaSelfHostedWorkHeartbeatResponse` object when the beta Record Heartbeat endpoint records a heartbeat for a work item in a self-hosted sandbox environment. The response field that holds the value is `state`.